After updating the system certificate store on her runner machines, Amara assumes the job is done. Her team lead asks whether Claude Code and the other tools will actually use the new certificates.

On a self-hosted runner behind the self-hosted Agent Proxy (public beta), programs other than git, such as Claude Code, must be pointed at the proxy's certificate authorities (CAs) with three environment variables:

- `NODE_EXTRA_CA_CERTS` names a file that contains the proxy's CA certificates.
- `SSL_CERT_FILE` names the whole system CA bundle with the proxy's CAs added.
- `REQUESTS_CA_BUNDLE` names that same whole bundle.

Git needs one more look. If Amara's runner sets `GIT_SSL_CAINFO` or the `http.sslCAInfo` option, she also adds the proxy's interception CA to whichever file that setting names.